A release engineer at a game studio has three chores for Claude Code that start at different moments. One is due every night, one whenever the build script says so, and one whenever somebody publishes a release on GitHub.

Cloud scheduled tasks in Claude Code (research preview, formerly routines) cover all three, because a task, which is a saved prompt with repositories and connectors, supports three trigger types:

* **Schedule** runs the task on a recurring cadence like hourly, nightly, or weekly, or once at a specific future time. This fits the nightly chore.
* **API** runs it on demand when an HTTP POST with a bearer token reaches the task's own endpoint. The build script uses this.
* **GitHub** runs it automatically in response to repository events such as pull requests or releases. This handles the release chore.